The prompt cache in the Claude API counts thinking settings as part of the cached prompt. Rolling back from adaptive thinking to extended thinking on Claude Opus 4.6 or Claude Sonnet 4.6 changes those settings: the type goes from `"adaptive"` to `"enabled"`, and a fixed `budget_tokens` budget comes back. As a result, the first request sent after the rollback misses the cache. In the Python SDK, the change that triggers the miss looks like this:

```python
# Before rollback
thinking={"type": "adaptive"}

# After rollback: the next request misses the cache
thinking={"type": "enabled", "budget_tokens": 10000}
```